**Signing in as an individual CVP grant holder**

Google or an equivalent identity provider is the only permitted route into the Anthropic account where an individual holds a Cyber Verification Program grant. Multi-factor authentication is needed on that account from the day access begins. A stricter standard arrives by December 15, 2026: a security key, passkey, or smartcard/PIV, with no email magic links. SMS, voice, emailed codes, authenticator-app codes, and push approvals fall short of that phishing-resistant standard. Together these form the MFA rule of Defense Access for Individuals.